Two different database variables are passed to the two Level 3 evaluations in the Claude Cookbook's July 2024 guide to retrieval augmented generation, a detail to notice when adapting the Python code. Retrieval metrics are computed against the newly loaded `level_three_db`. End-to-end accuracy, the score for final answers, is computed against the earlier Level 2 database, whose name is `level_two_db`.

```python
evaluate_retrieval(retrieve_advanced, eval_data, level_three_db)
evaluate_end_to_end(answer_query_advanced, level_two_db, eval_data)
```